A support operations manager built an add-on for drafting ticket replies and wants the entire escalation team to have it. Picking forty colleagues by name is tedious, and the team already exists as a user group.

On Claude Enterprise plans, the **Share with groups** setting lets members share skills and plugins they made with user groups. An Owner turns it on in **Organization settings > Plugins & skills > Policy**. It needs **Skill sharing** turned on as well, which is the setting that lets members share with specific people.

If **Organization settings** lists **Policy** as its own page, the two switches are named **Members can share plugins with groups** and **Members can share plugins with each other**. A member with custom roles also needs two role capabilities: **Share skills and plugins with org members** and **Share skills and plugins with groups**.